**My guess is that NDWA picked Claude for Ask Aya mainly over privacy. Is that right?**

Yes, privacy was the deciding factor, although it wasn't what started the discussion. Alistair Stephenson, Chief Strategy and Impact Officer at the National Domestic Workers Alliance (NDWA), said Anthropic's public emphasis on safety was "our entryway into the conversation." After that, the choice turned on privacy. Domestic workers include vulnerable communities, so when the NDWA team set out to choose a model for Ask Aya, its AI support tool, the security of user data was the first thing it evaluated.